Viktor, a site reliability engineer, keeps a few idle Claude Code processes ready overnight. Occasionally one dies before morning, and at shutdown he wants the unused ones gone. Each is a `SpareProcess`, the alpha handle that `prewarm()` returns in Claude's TypeScript Agent SDK v0.3.282 or later.

The spare's `exited` promise settles when the process exits, whether it was claimed or not. A spare that exits before it is claimed should be replaced, so Viktor watches `exited` and calls `prewarm()` again for any unclaimed spare that goes down.

For shutdown he calls `close()`, which terminates the process. Before a claim, `close()` discards the spare and rejects its `claimed` promise, so his code should expect that rejection:

```typescript
function discard(spare: SpareProcess) {
  spare.claimed.catch(() => console.log("spare discarded before a claim"));
  spare.close();
}
```